An architecture firm is moving to a new office with a new internet connection. Wen, who runs its network, has a Go script that updates the permitted network addresses in every vendor account, and the firm's Anthropic organization is the last one missing.

The resource Wen needs is the organization's IP allowlist, meaning its list of allowed IP addresses. The Anthropic Go SDK offers it in beta as `client.Beta.Organization.IPAllowlist`, with two methods that share the path /v1/organizations/ip_allowlist. `Get` sends a GET request to read the allowlist, and `Update` sends a POST request to change it.

```go
// query is an anthropic.BetaOrganizationIPAllowlistGetParams
before, err := client.Beta.Organization.IPAllowlist.Get(ctx, query)

// params is an anthropic.BetaOrganizationIPAllowlistUpdateParams
after, err := client.Beta.Organization.IPAllowlist.Update(ctx, params)
```

With `client` as the SDK client and `ctx` as a `context.Context`, each call returns `*anthropic.BetaIPAllowlist` along with an error.